Two behaviors of the Claude TypeScript beta tool runner depend on which SDK version is installed. On older installs, a turn that holds a tool call but stopped for a reason besides `tool_use` or `pause_turn` still has its tools executed, which is one reason to check `stop_reason` on each streamed turn. On newer installs, a turn ending in `pause_turn` is resumed automatically by the runner. The dividing release of `@anthropic-ai/sdk` is 0.121.0: the first behavior applies before it, the second from it onward.